# Code review: a Claude Code test script

The proposed shell script runs Claude Code non-interactively with `-p` (long form `--print`), which answers a query and exits:

```bash
claude --bg -p "run the tests and summarize failures" \
  --append-subagent-system-prompt "Cite file paths in every answer" \
  --append-subagent-system-prompt-file ./subagent-rules.txt \
  --betas context-1m-2025-08-07 \
  --allowedTools "Bash(npm test)" "Read"
```

**Blocking: `--bg` with `-p`.** `--bg` (also `--background`) starts a background agent, prints its session ID and management commands, and returns immediately. It can't be combined with `-p`/`--print`. The subagent prompt flags in this script apply only with `-p`, so drop `--bg`.

**Blocking: two subagent prompt flags.** The inline and file flags can't be used together. The file form is meant for text too long for the command line, so move the "Cite file paths" sentence into `subagent-rules.txt`. If you keep the inline flag instead, it requires v2.1.205 or later. It appends to every subagent's system prompt, nested subagents included, except a forked subagent, which reuses the conversation's own prompt.

**Question: how does this job authenticate?** `--betas` adds beta headers to API requests made with `-p`, and it is for API key users only.

**Comment: `--allowedTools` isn't a restriction.** It names tools that execute without a permission prompt, with exceptions such as reads from network paths. If the intent was to limit which tools are available, `--tools` does that.

Suggested revision, assuming an API key:

```bash
claude -p "run the tests and summarize failures" \
  --append-subagent-system-prompt-file ./subagent-rules.txt \
  --betas context-1m-2025-08-07 \
  --allowedTools "Bash(npm test)" "Read"
```